**Beginner question: does a Claude prompt cache entry get saved to disk somewhere as text?**

It doesn't. Prompt caching keeps two things: KV (key-value) cache representations and cryptographic hashes of the cached content. They are held in memory only, not stored at rest, for the cache TTL, meaning the entry's lifetime. That is a minimum of 5 minutes for the standard cache or 1 hour for the extended one. After expiry they are deleted promptly, though not immediately. Your prompts and Claude's outputs are not stored under this handling, which is eligible for zero data retention (ZDR) on `/v1/messages`. Restrictions apply to Covered Models, and raw text can be stored where a model's own data retention requirements apply or where needed to comply with law or combat misuse.